An intern at a climbing-gym chain emailed a setup file to a personal address, and it held the credential for an early-access link between Claude and the class-booking servers. The company's checklist says to cancel any leaked credential, but this one offers no such option.

The link is a research preview MCP tunnel in Claude Enterprise, and its page shows a **Beta token**. Setup tokens and connect tokens each have **Revoke** in a three-dot menu. A Beta token has no **Revoke**, so the response differs:

1. An Owner (Owner or Primary Owner) rotates the Beta token. Rotation disconnects the tunnel clients that use it, so gym staff should expect an interruption.
2. The Owner contacts the organization's Anthropic account team.

The banner or token on the tunnel's page decides which steps apply, not the **Beta** badge. A tunnel whose banner says "This is a beta tunnel" follows separate steps that archive it permanently.